**`enable_*` switches in anthropics/commerce-agents**

An `enable_*` switch on a role's config in anthropics/commerce-agents is turned off when the business does not have a given system at all. Doing so removes that system's tools (`absent_tools()`) and its prompt lines on all three paths: the Messages API runtime, the Agent SDK toolset and the MCP server. The executor then refuses those tool names. Skills that need the system are parked under `skills/_staged/`, and the prompt bytes are fixed for that deployment from then on.